Generated files can be recognized by the patterns `node_modules/`, `dist/` and `build/`, and sensitive files by `\.env$`, `credentials` and `\.pem$`. For security risks in code there are `eval\(`, `innerHTML\s*=` and `dangerouslySetInnerHTML`, and for debug code there are `console\.log\(`, `debugger` and `print\(`. All four sets appear in the writing-hookify-rules skill as common regexes for `file` event rules, the hookify rules that Anthropic's hookify plugin applies to the Edit, Write and MultiEdit tools.